Priya runs the front desk software for a small dental practice and wants patients to type something like "Set a reminder for my doctor's appointment. It's a week from Thursday" into a chat and have it simply work. She is learning to build with Claude on Google Cloud and wants a worked example of exactly this.

The tool use project in the Claude Academy course "Claude with Google Cloud's Vertex AI" matches her goal. It teaches Claude to set reminders for future dates by giving it custom tools, which are abilities that the developer builds and Claude can call. The target is a conversation in which that exact request gets the reply "OK, I will remind you." The project builds three tools one at a time: get the current date time, add duration to date time, and set a reminder. It starts with the date and time tool to show how tool calling works.